# A conversation about a second app's welcome screen

Priya's team runs a recipe app and is launching a meal planner, registered as a separate OAuth app. Both use signing in with Claude, a Beta Service. She asked Tomás about the planner's first screen.

**Priya:** Can the planner find recipe users by their `sub` claim?

**Tomás:** No. `sub` identifies a Claude account within one OAuth app, and it's pairwise, so our two apps see different values for the same account. Within the planner it's stable. Store it whole, compare it case-sensitively, allow 255 ASCII characters, and don't parse it.

**Priya:** The screen greets people by name.

**Tomás:** `name` holds the account's full name, but only if we request the `profile` scope and the account has a name. Plan a greeting without it.

**Priya:** And the weekly menu goes to `email`?

**Tomás:** We get that claim only with the `email` scope. It may be an Apple relay address on `privaterelay.appleid.com` or `private.icloud.com`, and our messages might not arrive there. Ask the person for a contact address.

**Priya:** How do we know the address is verified?

**Tomás:** `email_verified`, which also needs the `email` scope, is `true` or absent, never `false`. Absent at sign-in means unverified. It's `true` in three cases: Google sign-in with Google reporting the address verified, the organization's single sign-on with the address on one of its verified domains, or a sign-in link or code that Anthropic emailed to the address.

**Priya:** Anything else in the token?

**Tomás:** `auth_time` says when the person last authenticated to Claude. `nonce` returns the value from our authorization request, which we check. If we send none, it's absent.